The `max_uses` setting on a `web_fetch` tool entry caps how many fetches Claude makes in a single turn of the Messages API. A fetch that fails still uses up one of the allowed fetches. Leaving the setting out means there is no limit, because it has no default. One exception concerns Resumable Messages, which are in beta: when a turn is resumed with a resumption token, the cap applies to each request instead of the whole turn, so the turn's total can exceed `max_uses`. Managed Agents do not offer this setting.